After raising `max_tokens` to 30,000 so that Claude could translate whole book chapters, a developer at a small publisher finds that her Rust program's `create()` call now errors without the request ever going out. This is how the Claude API Rust SDK behaves: with the default timeout, the non-streaming `create()` fails before sending when `max_tokens` is above 21,333. Requests over that threshold should be streamed, using `create_stream` in place of `create()`.

```rust
let params = params.max_tokens(30000);
let mut stream = client.messages().create_stream(params).accumulate().await?;
let message = stream.final_message().await?;
```

Streaming delivers the response as events, but the translator does not have to handle them. Calling `accumulate()` before `.await` makes the stream build the final message, and `final_message()` returns the complete chapter translation.